A news-digest job calls the Claude API overnight and logs HTTP 429 on every request. The SDK retried automatically, the developer's own backoff loop retried for hours more, and nothing succeeded. The responses look like routine throttling:

```json
"type": "rate_limit_error"
```

One detail in the logs matters: none of the responses has a `retry-after` header. This pattern fits an organization that has reached its usage tier's monthly spend cap, the most it can spend on the API in a calendar month. While usage is paused by the cap, requests return 429 with the same `rate_limit_error` type as an ordinary rate limit, and without `retry-after`.

Retrying fails until access resumes, and that includes the SDK's automatic retries. The job should stop and alert someone. Access returns at 00:00 UTC on the first of the next month, or sooner on moving to a higher tier.